A music-licensing company has Claude Opus 5 chat with filmmakers about which tracks suit a scene. Its product manager saw that Claude Opus 5.5 is "78% cheaper" and penciled that figure into the plan.

The 78% is the saving per solved task on Anthropic's SWE-bench Pro subset. That benchmark and Terminal-Bench 3, which Anthropic also used to measure upgrades, share a shape: an agent works alone on one written task, and tests check the result. A back-and-forth chat about soundtrack mood is different work.

The size of the saving depends on the work. For the same move from Claude Opus 5 to Claude Opus 5.5, Anthropic's figure for typical workloads is 40%. The manager should run a sample of real conversations through both models and compare score and cost per completed task before fixing a number.